At a climbing gym, the lobby screen sometimes shows a route's wall number where its grade should be. The display code fills three slots with the values from Claude's JSON in the order they arrive, and the schema has an optional `setter` property.

Structured outputs on the Claude API give different ordering behavior in three cases:

* **Required properties in JSON outputs** keep the order of the schema's `properties`.
* **Optional properties** can appear in any position with most schemas.
* **Strict tool inputs** (tools with `strict: true`) can have their properties in any order.

An optional `setter` that lands early shifts the values after it by one slot. The repair is to read each value by key, so the grade slot always takes `grade` and the wall slot always takes `wall`. The same lookup keeps working if the gym later receives this data as a strict tool's input.